Rosa runs a small online lending business. She wants to confirm who her applicants are and spot suspicious payments, and she would rather ask for these things in ordinary sentences than click through several dashboards. Browsing the Claude marketplace, she finds Didit, a plugin described as a way to "verify identities, screen for fraud, and monitor transactions in natural language." The plugin is built on the Didit MCP server, which supplies Claude with Didit's tools. According to its listing, that server gives Claude access to a complete identity and fraud stack over natural language. That claim is Didit's own. The marketplace page carries an "Add to Claude" button, which is where Rosa would start.